**Can I jump to page 3 of my plugin list by building the `page` value myself? And how big can a page be?**

Don't build it. List endpoints in the Claude Enterprise Plugins API use an opaque cursor. The first request returns up to `limit` rows and a `next_page` string. Pass that string unchanged as the `page` parameter on the next request, and repeat until `next_page` is `null`. Never parse, modify, or construct the cursor.

`limit` defaults to 20 and has a minimum of 1. The maximum depends on the resource: 100 for plugins, installation settings, and shares, and 1,000 for versions and marketplaces. Every list is ordered newest first.